**Writing the read-only pass-through**

Diego is a data engineer whose code-exploration agent, built on the Python Claude Agent SDK, pauses for approval whenever it looks at files. He wants a short function that lets looking through but leaves changes to the usual checks.

That function is a hook, a callback the SDK runs on agent events. It first exits with `{}` unless the event is `PreToolUse` (before a tool call), then approves the Read, Glob and Grep tools:

```python
async def auto_approve_read_only(input_data, tool_use_id, context):
    if input_data["hook_event_name"] != "PreToolUse":
        return {}

    read_only_tools = ["Read", "Glob", "Grep"]
    if input_data["tool_name"] in read_only_tools:
        return {
            "hookSpecificOutput": {
                "hookEventName": input_data["hook_event_name"],
                "permissionDecision": "allow",
                "permissionDecisionReason": "Read-only tool auto-approved",
            }
        }
    return {}
```

The `allow` result skips most permission prompts, though not every one. A TypeScript version casts with `const preInput = input as PreToolUseHookInput`, defines `const readOnlyTools = ["Read", "Glob", "Grep"]`, and tests `readOnlyTools.includes(preInput.tool_name)`. Either callback must be registered under `PreToolUse` in the options' `hooks` field.